A connection that works for Claude in one Slack channel may be missing when the same people move to a direct message among themselves. If an admin attached that connection to the single channel, it doesn't carry over. What Claude does have in the new conversation is the set of connections, instructions, and repositories configured by an admin for the workspace and the organization. This is the access rule for Claude Tag in group DMs.